Wispr Flow is an integration listed in the Claude marketplace at claude.com/marketplace/plugins/wispr-flow. It brings a user's meetings, notes and tasks from Wispr Flow into Claude. The listing's tagline reads: "Your meetings, notes, and tasks from Wispr Flow — now native context for Claude." The page carries an "Add to Claude" link for connecting the integration.